**Troubleshooting the text editor tool: nothing is truncated, nothing is edited**

The text editor tool (`str_replace_based_edit_tool`) lets Claude view and change text files through the Messages API. Both problems below trace back to one property: the tool is client-side. It runs in your environment, so Claude only emits `tool_use` blocks describing commands, and your application does the reading and writing.

**Symptom: `max_characters` is set, yet whole large files still reach Claude.**

`max_characters` is an optional field of the tool definition that governs truncation when big files are viewed. Check two things.

First, look at the code that runs the `view` command. When the field is configured, that code must cut the file contents to the stated length before returning them. With `"max_characters": 10000`, the handler shortens what it read to 10000 characters and then builds the `tool_result`.

Second, confirm the tool version. The parameter is compatible only with `text_editor_20250728` and later versions, so a definition with an older type cannot use it.

**Symptom: Claude requested an edit, but the file on disk is unchanged.**

A `tool_use` block is a request that takes effect only when your application acts on it. For a `str_replace` command, read the file path, the old text and the new text from the request, make the substitution in the file, and return the result to Claude. For `insert`, add the supplied text at the line number that Claude specified. If your loop stops after receiving the block, no edit happens.